**Q: New to Claude Code here. Why would it ask my permission to run `which`? Isn't that just a harmless lookup?**

It depends on the flags. Claude Code 2.1.319, released November 6, 2026, changed the Bash tool, which runs shell commands, to ask for permission before running `which` with flags outside a lookup/display set.

When you see a prompt for `which`, read the full command in the request and look at the flags Claude attached. On 2.1.319 or later, a flag outside that lookup/display set triggers the request. The change targeted those flags specifically rather than every use of `which`. To confirm which Claude Code version you have installed, run `claude --version`.